Having set up the company's AWS KMS key for a parcel-locker support bot in the Claude Console, an admin repeats the job in claude.ai and hunts for the same button to test the connection.

There is no separate test step there, because the two products check customer-managed encryption keys (CMEK) differently. Claude Platform leaves the check to you: in the **Encryption keys** list, click **Verify** beside the key, and the result reads **Connected** or **Connection failed**.

Claude Enterprise runs its check after you click **Add**, and it may need up to 30 seconds. Success shows **Encryption key configured.**, after which you click **Done**. Failure shows **The encryption key couldn't be added.**, and you find the cause and retry. A successful add on Claude Enterprise is irreversible for the whole organization.